**I know exactly which titles, industries and company sizes I want to target. Can RocketReach in Claude give me a filtered list that I can take elsewhere?**

Use build-list, one of the five components of the RocketReach plugin for Claude Code and Cowork. It builds a list of either people or companies by filtering on title, seniority, department, industry, company size, location and more. The result comes back as a structured table, and you can export that table. If you would rather describe your ideal customer in plain English than set filters, the same plugin has a separate component called prospect, which returns a ranked table of decision-makers.